**A count that comes back lower than the conversation suggests**

When a Claude API count seems to miss part of a customer's conversation, check which ID the counting call carried. Earlier thinking blocks can be excluded from the total if the conversation was attributed to a `passthrough` user profile and the ID then changed or went missing. A counting helper that skips your shared client wrapper is one way to lose it. Set the `anthropic-user-profile-id` header on token counting requests to the same `uprof_` value used for that conversation's Messages requests.